**Handover note: reporting credentials for a company on both the Claude Platform and Claude Enterprise**

Welcome to the analytics scripts. Two keys are in use, and they are not interchangeable.

**Console Admin API key (`sk-ant-admin01-...`).** The daily developer-productivity script calls the Claude Code Analytics API, and this key is its credential. If you need a new one, ask an organization admin, who creates it on the Admin keys page of the Claude Console. Do not put it in the Enterprise script, because it cannot call the Claude Enterprise Analytics API.

**Analytics API key.** The Enterprise script calls the Claude Enterprise Analytics API, whose endpoints serve engagement, adoption and cost data for our Claude Enterprise organization. The key is an Enterprise Admin API key with the `read:analytics` scope, and the primary owner creates it in claude.ai. It also works with the Usage and Cost Analytics API. Admin API endpoints such as those for members and invites need other scopes.

Three details matter when you edit the Enterprise script:

- Every request sends the `anthropic-version` header.
- The default rate limit is 60 requests per minute across all endpoints of this API. It applies to the organization, so a second key adds no capacity.
- Amounts arrive as decimal strings in cents. In Python:

```python
from decimal import Decimal

dollars = Decimal("41280.000000") / 100  # $412.80
```

**Outside these scripts.** Audit and compliance data is the job of the Compliance API. It must be set up first, and its key types are its own, so treat it as separate from the two keys above.